# Code review: a script that fetches a memory store on Amazon Bedrock

A pull request adds a shell script that retrieves a memory store through the beta Managed Agents API on Amazon Bedrock. The reviewer left three comments, followed by the revised command.

**Path value.** The draft placed the store's name, "User Preferences", at the end of the URL. The path parameter `memory_store_id` is a string that holds the store's ID, which starts with `memstore_`. Pass a value like `memstore_01Wf3kQ8tZxB2mVr7HcJ4aNd` through `$MEMORY_STORE_ID`.

**Anthropic headers.** The draft sent neither header. This endpoint lists both as optional: `anthropic-version` is a string, and `anthropic-beta` is an array of AnthropicBeta values. Anthropic's example request still includes both, with `2026-10-21` as the version and `managed-agents-2026-04-01` as the beta value, and the reviewer asked the script to match it.

**Authentication.** The draft had `--aws-sigv4` and `--user` but dropped the token header. The example's AWS SigV4 setup has three parts: the signing option, the key pair written as `"$AWS_ACCESS_KEY_ID:$AWS_SECRET_ACCESS_KEY"`, and `x-amz-security-token` set to `$AWS_SESSION_TOKEN`.

The revised command applies all three comments:

```bash
curl https://bedrock.$AWS_REGION.amazonaws.com/anthropic/v1/memory_stores/$MEMORY_STORE_ID \
    -H 'anthropic-version: 2026-10-21' \
    -H 'anthropic-beta: managed-agents-2026-04-01' \
    --aws-sigv4 "aws:amz:$AWS_REGION:bedrock" \
    --user "$AWS_ACCESS_KEY_ID:$AWS_SECRET_ACCESS_KEY" \
    -H "x-amz-security-token: $AWS_SESSION_TOKEN"
```

The reviewer also confirmed that the signing string ends in `bedrock` and names the same region as the host.